Claude Sonnet 5.5 chooses for itself, request by request, how much reasoning to do before it answers. That happens even when a call contains no `thinking` parameter at all, because the behavior is the model's default. The mode is called adaptive thinking, and it is how extended thinking works on `claude-sonnet-5-5`. To name it explicitly in an Anthropic Python SDK call, pass this argument:

```python
thinking={"type": "adaptive"}
```

Omitting the argument and passing it as shown both leave the amount of thinking up to Claude Sonnet 5.5.